# Disabling a federation rule for one workspace in the Claude API

The Claude API's beta organization endpoints include Remove Federation Rule Workspace, which turns off a workload identity federation (WIF) rule for a single workspace. The link between a rule and a workspace is called an enablement, and this endpoint removes it:

```
DELETE /v1/organizations/federation_rules/{federation_rule_id}/workspaces/{workspace_id}
```

Both identifiers travel in the URL path as strings. The first, `federation_rule_id`, is the ID of the federation rule. The second, `workspace_id`, is the ID of the workspace for which the rule should be disabled. The caller authenticates with an OAuth access token that has the `org:admin` scope, because the endpoint does not accept Admin API keys.

A successful call returns HTTP 200 with a three-field object:

```json
{
  "federation_rule_id": "federation_rule_id",
  "type": "federation_rule_workspace_deleted",
  "workspace_id": "workspace_id"
}
```

The `type` field holds `"federation_rule_workspace_deleted"`. The `federation_rule_id` field is the tagged ID of the rule, and `workspace_id` is the tagged ID of the workspace that the delete request named.

Removal is idempotent, which means that repeating the request is safe: it succeeds even when the enablement was already removed. A 200 response therefore does not tell the caller whether this particular request removed the enablement or whether an earlier one did. The `workspace_id` in the response identifies the workspace named in the request in either case.